**I'm curious what was going wrong at Lotte Homeshopping before they brought in Claude. Was it trouble finding products to sell?**

No, the trouble lay in getting products launched. Anthropic's case study describes Lotte Homeshopping as specializing in quickly sourcing trendy merchandise, but says the Korean home shopping operator faced significant delays in its product launch process. The cause was communication bottlenecks between its quality assurance (QA) teams and its product partners. Partners needed to verify test reports, documentation and regulatory compliance markings before any product could go live, and that meant time-consuming back-and-forth through multiple channels. Oh Ju-young of Lotte Homeshopping put it this way: "The communication between our QA team and partners was delaying our launch timeline."